**How an agent loop with an advisor comes to an end**

A finished answer (`end_turn`), a cutoff that needs handling (`max_tokens`), or ten iterations will each stop Anthropic's example Python loop for Claude's advisor tool (beta), in which an executor model consults a stronger advisor model. The iteration limit is set like this:

```python
MAX_TURNS = 10  # agent loop cap
```

Just two stop reasons lead to another request. One signals a server tool still pending, so the loop appends the assistant content and sends again: `pause_turn`. The other signals client tools to run: `tool_use`.